With `order_by=updated_at`, a Compliance API request to list remote sessions (sessions that run in the cloud) counts against a lower limit for that order once the shared limit of 600 requests per minute has let it through. The response's `anthropic-ratelimit-requests-*` headers describe one of these two limits. If one of them refused the request, it is the one described. Otherwise the headers cover whichever of the two has fewer requests left.